**One error code, two runbook entries?**

*On-call lead here. I assumed `async_tools_unsupported` always means "change the model." Can our Managed Agents runbook just say that?*

No, have people read the message. When you create a session in Claude Managed Agents (beta, header `managed-agents-2026-04-01`), that 400 code has two causes:

- `does not support async tools`: the model named in the message is the problem. Choose a model that supports async tools.
- `is not available for this session`: Anthropic doesn't offer async tools to the caller or for the session's configuration, or has stopped offering them. Contact support.

One fix works for both: omit `async_tools` from the request. That field is `asyncTools` in the Java and PHP SDKs and `AsyncTools` in the C# and Go SDKs.